At a bakery pre-order startup, the product manager keeps checking her inbox for word on the Claude login, although a contractor was the one who submitted it. She also wants to know whether the demo for investors can go ahead meanwhile.

Once an OAuth app for Sign in with Claude (a beta service) is submitted, its status shows **In review**, unless Anthropic approves it immediately. Test users keep their access throughout, so a demo from a test account works. The result usually arrives by email, and it goes to the person who published the app, here the contractor.

There are two outcomes. **Active** opens sign-in to any Claude user. **Not approved** leaves it restricted to test users, and the way to request another review is to contact Anthropic support.